If another .NET package in your project is built on the core abstractions of `Microsoft.Extensions.AI.Abstractions`, the Claude API can take part through the Anthropic C# SDK. Two SDK types support this kind of use: the main `AnthropicClient` class and `Anthropic.Services.IBetaService`. The link is the SDK's own implementation of the `IChatClient` interface. To obtain one from an `AnthropicClient` named `client`, pass the ID of the model you want, here `claude-opus-5-6`, to `AsIChatClient`:

```csharp
IChatClient chatClient = client.AsIChatClient("claude-opus-5-6");
```